**I'm a product manager, not much of a coder. Is there somewhere I can click around and try out an agent for Claude Managed Agents?**

Open the Console agent builder, a visual interface in the Claude Console where you create, configure and test agents.

It helps to know what an agent consists of. Claude Managed Agents calls it an agent configuration: the model, system prompt, tools, MCP servers and skills that a session runs, held together as one unit. The configuration is reusable, so the same setup can serve more than one session. It is also versioned, which matters when your team revises the system prompt or the tool list over time.